**Our inventory lookup sometimes returns an empty string and sometimes blows up. What should a Claude Managed Agents session get back in those cases?**

A `user.custom_tool_result` event either way. Anthropic's TypeScript reference loop catches the exception and reports it as text beginning `Tool failed:` with `is_error` set to true. An empty result is swapped for "(no output)". The event points to its call through `custom_tool_use_id`.

```typescript
let text: string;
let isError = false;
try {
  text = await callTool(call.name, call.input, signal);
} catch (error) {
  text = `Tool failed: ${error}`;
  isError = true;
}
const event = {
  type: "user.custom_tool_result",
  custom_tool_use_id: call.id,
  content: [{ type: "text", text: text || "(no output)" }],
  is_error: isError
};
```

`call` is the `agent.custom_tool_use` event and `callTool` is your own function. Deliver the event with the beta method `sessions.events.send`.